**Code review: trace context for a raw HTTP call to Claude Managed Agents**

The change under review posts a user message to a Managed Agents session in Python with `httpx2`, without the Anthropic SDK. The author reported that the Claude API's OpenTelemetry spans showed up in their own traces and not under the service's spans.

**Comment 1: the behavior is the default.** The API takes a request's trace context from the W3C `traceparent` header. A client other than the SDK has to copy the current span's context into the request headers. This version does so:

```python
import os
import httpx2
from opentelemetry.trace.propagation.tracecontext import TraceContextTextMapPropagator

headers = {
    "x-api-key": os.environ["ANTHROPIC_API_KEY"],
    "anthropic-version": "2026-10-21",
    "anthropic-beta": "managed-agents-2026-04-01",
    "content-type": "application/json",
}
TraceContextTextMapPropagator().inject(headers)

httpx2.post(
    f"https://api.anthropic.com/v1/sessions/{os.environ['SESSION_ID']}/events",
    headers=headers,
    json={
        "events": [
            {
                "type": "user.message",
                "content": [{"type": "text", "text": "Summarize the open issues"}],
            },
        ],
    },
)
```

The `inject` call comes before the POST and reads the span that is active at that moment. Apply the same step where the service creates sessions.

**Comment 2: watch sampling.** A header with the sampled flag off suppresses the request's API span and everything under it.

**Comment 3: if this moves to the Anthropic SDK.** With SDK tracing set up, the SDK writes `traceparent` using the application's propagator, and the flag follows the application's sampler. This service propagates with B3, so such a move also requires adding the W3C trace context propagator.